An administrator at a biotech startup edited the gateway configuration an hour ago to allow longer thinking, yet a developer who has had Claude Code open since morning still sees turns fail at the old point. The YAML looks correct.

Two restarts are needed, in order. After `CLAUDE_STREAM_IDLE_TIMEOUT_MS`, Claude Code's stream idle timeout, is added to a policy in `gateway.yaml`, the administrator first restarts the Claude apps gateway so that it reads the edited file; the gateway reads `gateway.yaml` at boot. Developers then restart Claude Code to get the value. In this case the administrator restarts the gateway, tells the covered developers to close and relaunch Claude Code, and asks the one who reported the failure to try the long turn again.